A `plugin_share` object describes one recipient of a member-owned plugin in the Claude Enterprise Plugins API. Besides `type`, it holds `plugin_id`, `target` and `granted_at`:

```json
{
  "type": "plugin_share",
  "plugin_id": "plugin_01Mr2wP7sU3aJ8vX5cY6nS9t",
  "target": { "type": "organization_member", "user_id": "user_01WCz9BvGLdMYRUMmcAxMWvW" },
  "granted_at": "2026-08-20T15:12:00Z"
}
```

`granted_at` normally gives the moment the share was given. If the owner has since changed the share in claude.ai, it gives the time of that change.